An IT manager at a regional orchestra insists that she signed off a control last week, but the team's tracker says "nobody". The tracker prints that word whenever `attestation` is `null` in the Security posture results from Claude Platform's Compliance API. A `null` there does not prove that nobody attested, because the response leaves some attestations out:

- Failed (`control_failed`) attestations are never shown, on manual or automatic controls.
- Completed attestations on automatic controls are never shown.
- Attestations of any value on information-only controls are never shown.
- An accepted risk on an automatic control is `null` while the check passes on the accepted value.

The tracker's label should read "none shown" instead of "nobody". To confirm the manager's sign-off, the team can look in the Activity Feed, which also records attestations of the kinds that the response leaves out.